# Worked example: finding the at-risk item on a closing checklist

The closing-checklist skill, part of the corporate-legal plugin in Anthropic's claude-for-legal repository, does not treat every blocking item as equally urgent. Its own illustration contrasts a consent that takes 30 days to obtain, which is critical path, with a good-standing certificate that takes 2 days, which is not, although both block the close.

To separate them, the skill tells Claude to estimate time-to-complete for each blocking item and apply this test:

`(due date - today) < estimated time`

An item that meets the test is at risk.

Take two items from the skill's sample "Project Falcon" checklist, and suppose for this example that today is 2026-04-01.

- **CP-002, Acme Corp consent to assignment**, is due 2026-04-20, which is 19 days away. With an estimate of 30 days, 19 is less than 30, so the item is at risk.
- **CD-001, Certificate of good standing — Target (DE)**, is due 2026-04-28, which is 27 days away. With an estimate of 2 days, 27 is not less than 2, so it is not at risk.

At-risk items lead every status report, so CP-002 would appear first, in a table whose columns are ID, Item, Due, Status and Days to due. The report closes with a Critical path line identifying whichever items would move the closing date if they slipped, and in this example the Acme consent fits that description.

A real deal may carry many more rows. Once the checklist exceeds about 10 items, or any time the user asks, the skill calls for offering a dashboard. It shows counts by status (done, in progress, not started, at risk), a critical-path view grouped by workstream, and a sortable grid with item, owner, due date and days-to-due.